Wanting proof that alerts worked, the developer at a climbing-gym chain started a review of the membership agents' sessions by hand, saw one marked as dangerous in the console, and watched an empty inbox. Several sessions flagged last week had never produced a message either.

Both results match how risk detection behaves on a self-hosted Managed Agents server. It emails about flagged sessions in one case only: a daily check finds new high-risk sessions. Clicking **Run check** isn't the daily check, so it is no test of the email path.

Last week's sessions have a different explanation. A daily check found them while the server had no `mail` settings, and risk detection never emails about such sessions, even after mail is configured. To test delivery, the developer should send a test email.